Event timing in Access Transparency follows a fixed order. An event shows up on the Compliance API Activity Feed within 2 business days of the access. It is appended to the transparency log (beta), the signed append-only record of these events, only once it is eligible to be served, and the feed serves it after that write. Two things follow. The log never reveals an event early, and for a brief interval an entry may be visible in the log while the feed does not yet list its event. Such a gap is expected and is not a discrepancy.